**Q: How can I tell at a glance whether the morning pulse refreshed the dashboard, and what happens if publishing breaks?**

Read the last line of the run. For the morning-plant-pulse skill in the Claude for Manufacturing plugin, that line is normally the dashboard line with the Operations Command Center's URL. When the publish fails or the publishing tools are absent, the run uses a fallback with three parts: the page offered in the conversation, a placement line ("save it over yesterday's"), and the statement "The dashboard was not updated: [reason]." The skill says the run never stalls on a failed publish.